While planning a seating app for a research lab, Yuki assumes that the account-wide permission for viewing Zoom workspace reservations includes everything the ordinary one does. Her app must also draw the floor plan so people can find their desks.

The assumption misses one API. In the classic OAuth scopes reference of the partner-built Zoom plugin for Claude, Get a workspace location floor map is listed under `workspace:read` but not under `workspace:read:admin`. Scopes are the named permissions an app requests. The other six `workspace:read` APIs appear under both: List workspaces, Get a workspace's reservations, Get a workspace reservation by reservationId, Get a desk assignment, Get a location's hot desk usage, and List workspace additional information with time range.

Going by that reference, Yuki includes `workspace:read` for the floor map even if she also requests the admin scope.